**Adjusting how hard Claude works partway through a task**

A nonprofit grant writer uses a local Cowork project in Claude Desktop on an older laptop with little free storage. Midway through a session she moves from simple formatting to a tricky budget narrative and wants to change how much effort and thinking Claude applies. She is also about to set up Cowork on a colleague's nearly full machine.

Claude Desktop v1.11187.4 (2026-06-05) covered both concerns. It added in-session effort and thinking controls for local Cowork projects, so she can adjust those settings from within the session she is working in. The controls were announced for local projects specifically.

That release also added a low-disk-space warning that appears before Cowork downloads the files it needs to run. If her colleague sees it, they can clear space before the download.